Federated cloud access for Claude Tag is in public beta, according to the README of the `anthropics/claude-tag-wif-gateway-sample` repository. A gateway is an endpoint that an organization registers and that Anthropic then calls directly. Gateways are connected in Claude Tag admin settings by either an organization Owner or an admin with full Claude Tag management permission. The README states that this connection is made with no Anthropic involvement.